Claude Opus 5.5 (`claude-opus-5-5`) is available on five platforms:

- the Claude API
- Claude in Amazon Bedrock
- Claude Platform on AWS
- Claude Models on Google Cloud (Google managed)
- Claude in Microsoft Foundry

Fast mode, which is in research preview, is available for Claude Opus 5.5 on the Claude API.